Marisol runs finance for a regional furniture retailer. Each quarter she loses most of a week to the same job: copying in the numbers that just closed, stretching the spreadsheet forward, building an optimistic and a pessimistic version, and explaining it all to executives who dislike jargon.

Claude can take on that whole sequence, which Claude Academy describes as its forecast scenarios use case. Claude pulls the latest actuals into her driver model (the financial model built on the inputs that drive results) and extends it through the next four quarters. It then runs three scenarios, base, upside and downside, and lists the assumptions it changed in each one. The final deliverable is a one-page memo in plain English for the leadership review. Marisol puts her files in one folder, gives Claude access to it in the Claude desktop app, and asks for these steps in a single prompt.